`STOREFRONT_MCP_USER_ID` names the one customer for whom the reference storefront-mcp-server in `anthropics/commerce-agents` acts. Its README describes a different arrangement for production. There the server derives the customer from the authenticated request and builds a `ShoppingSessionContext` from it for each connection. The executor, the cart and the memory are all keyed by that identity. The README adds a firm rule: "a user id is never a tool argument."